**Can I assume every response has a container id?**

*My Go code copies `response.Container.ID` into the next Claude API request unconditionally, to reuse the container with its Agent Skills. Safe?*

Add a guard. The Anthropic Go SDK leaves `response.Container.ID` as an empty string when the response has no container, so compare it with `""` before setting the id on the follow-up:

```go
if response.Container.ID != "" {
    next.Container.OfContainers.ID = anthropic.String(response.Container.ID)
}
```

In this snippet, `next` is the follow-up `anthropic.MessageNewParams`. Its `Container` field should already hold `OfContainers: &anthropic.ContainerParams{Skills: skills}`, with the same skills as the first request. When the id is empty, the assignment is skipped and `ID` stays unset.